**When should my loading indicator disappear?**

*I hide the spinner on the first `thinking_delta` event. With Claude Opus 5.6 and `display: "summarized"`, users then stare at an empty panel for a while.*

Hide it on the first delta that has text in it. Claude Opus 5.6 and Claude Sonnet 5.6 send the thinking summary once the reasoning has ended, not while it is under way. A streamed Messages API response from either model therefore pauses before the summary, and any `thinking_delta` events that arrive in that pause hold an empty `thinking` string.

In the Python SDK, test the content as well as the type:

```python
if delta.type == "thinking_delta" and delta.thinking:
    print(delta.thinking, end="", flush=True)
```

Also clear the spinner on a `text_delta`, since adaptive thinking may skip the thinking block.